One task remains for the developer retiring a flashcard app's Google Cloud bucket: take away Anthropic's permissions without touching anything else that Terraform manages. The bucket was customer-owned storage for Enterprise Frontier Safeguards (EFS, in beta).

This step is allowed only after the Anthropic account team confirms that Anthropic has stopped using the bucket. Then a targeted destroy removes the five grant resources, with the values from the last apply in place of these examples:

```bash
terraform destroy \
  -target=google_storage_bucket_iam_member.object \
  -target=google_storage_bucket_iam_member.list \
  -target=google_storage_bucket_iam_member.bucket \
  -target=google_storage_bucket_iam_member.review_object \
  -target=google_storage_bucket_iam_member.review_bucket \
  -var "project_id=acme-claude-storage" \
  -var "project_number=123456789012" \
  -var "organization_id=8a3f2c1e-5b7d-4e9a-a1c6-2f4e8d0b7c35" \
  -var "bucket_name=acme-claude-retention" \
  -var "region=us-east5"
```

The developer reads the plan before approving it. It must add nothing, change nothing, and destroy only `google_storage_bucket_iam_member` resources. Pipelines that apply the setup file need to be stopped already, because an apply would create the grants again.